**Choosing a PHP SDK version for Managed Agents features**

Filtering threads by status, configuring multiple agents and using workflows in Managed Agents all require `anthropics/anthropic-sdk-php` 0.57.0 or later, released 2026-10-09. An agent's execution identity, named `execution_identity`, came five days afterward in 0.58.0. The URL sources option of the Managed Agents `web_fetch` tool config, `url_sources`, is the earliest of these and shipped in 0.55.0 on 2026-10-06.